**Q: Our config keeps one model name per provider. How many distinct strings do I need for Claude Mythos 5.2?**

You need two. Amazon Bedrock (bedrock-runtime) has its own model ID, and every other platform shares a single one:

| Platform | Model ID |
| :--- | :--- |
| Amazon Bedrock (bedrock-runtime) | `global.anthropic.claude-mythos-5-2` |
| Claude API | `claude-mythos-5-2` |
| Microsoft Foundry | `claude-mythos-5-2` |
| Claude Models on Google Cloud (Google managed) | `claude-mythos-5-2` |
| Claude Models on Google Cloud (Anthropic managed) | `claude-mythos-5-2` |

A simple layout is to make `claude-mythos-5-2` the default and override it for Bedrock alone, where the ID gains the `global.anthropic.` prefix. The version is written with a hyphen, `5-2`. Remember that Claude Mythos 5.2 is available only to organizations verified through Anthropic's verification programs.